A master's student with a short funding window resents being told to spend days listing assumptions when he could be at the bench. He asks his mentor what the delay buys him.

The risk assessment skill in Anthropic's bio-research plugin answers plainly. It states that time spent on risk analysis is the most valuable investment a scientist can make. A well-understood risk profile allows either "moving forward with confidence or pivoting with clarity," and the skill counts both as valuable outcomes. It also says a rigorous assessment helps avoid years of work on projects with insurmountable obstacles.

The mentor explains how this plays out for the student. If the analysis shows manageable risk, he proceeds knowing which tests come first. If it shows the project needs too many miracles, he learns that before investing years and can reframe the project or choose another.